A new hire at a climbing-gym chain inherits the assistant that answers members' questions about classes and belay courses. It calls `claude-opus-4-7`, and she is unsure whether that is the newest Opus model or whether something is about to break.

Nothing is broken. Claude Opus 4.7 is a legacy model, and it remains available, so the assistant can keep running as written. It is no longer the current Opus model, though. That role belongs to Claude Opus 5.6, and Anthropic recommends that developers on Claude Opus 4.7 consider migrating to it.

Her practical step is to leave today's integration in service and schedule the move as planned work. Anthropic's migration guide for Claude Opus 5.6 describes what changes when moving from Claude Opus 4.7, which gives her the list of things to review first.